**Token counts available from List Sessions on Amazon Bedrock**

Input tokens and output tokens are the only two usage counts that appear for a Claude Managed Agents session in the list of sessions on Amazon Bedrock, and both are cumulative for that session. Anyone who needs the remaining counts has to retrieve the individual session. The beta API type that carries this shortened usage figure in list results is `BetaManagedAgentsBedrockSessionListItemUsage`.